**Briefing: Claude, self-healing, and buying Doppel**

**What is Claude's connection to Doppel?** Doppel, a platform for defending against social engineering, is labeled "Powered by Claude" on Claude Marketplace. Specifically, Claude powers Doppel's self-healing architecture. The benefit claimed in Doppel's listing is cumulative: "your security stack gets stronger with every decision."

**Where else does the term self-healing appear?** It is also used for Email Security, the Doppel capability that defends the inbox. The listing describes this as self-healing email security that catches sophisticated threats and takes them down. It pairs that claim with a second one, that the protection works while keeping business moving. Self-healing therefore describes Doppel at two levels, the architecture that Claude powers and the email defense in particular.

**Whose claims are these?** The statements about a stack that strengthens with each decision and about stopping sophisticated email threats come from Doppel's Claude Marketplace listing, which presents the product to prospective buyers.

**How is Doppel bought?** It is available through Claude Marketplace. Customers who are eligible can apply a portion of their Anthropic commitment to the cost of Doppel. Two limits are built into that offer: it depends on eligibility, and it concerns a portion of the commitment. Organizations are invited to contact the team to find the purchasing path that fits them.